# The Auto mode safety check in Claude Desktop on 3P

Claude Desktop on 3P sends inference to a model provider that an administrator selects. Setting `inferenceProvider` to `anthropic` makes Anthropic's Claude API that provider.

In Auto mode, a safety check reviews Claude's actions and blocks the ones it judges risky. A session asks the model provider to perform this review. Every request that asks for a review describes the session to the provider, including details such as folder paths and a user name.

A second reviewer covers the cases in which the provider gives no review. Claude Code, which runs Claude Desktop's sessions, has a built-in safety check that reviews actions when the provider doesn't. That built-in check ends on February 16, 2027, at 10 AM Pacific Time (18:00 UTC). The date and time apply to all organizations.

Announcements about this change use two other names for the reviewers:

| Term in announcements | What it means |
|---|---|
| client-side checks | Claude Code's built-in safety check |
| server-side checks | the model provider's review |

Only the first of the two is ending. Once it has ended, what happens in a session depends on whether the provider's review arrives. A session that gets the review works as it did before. When an action needs a review and none comes, the action either waits for a user's approval or doesn't run.

Consider two sessions in Auto mode after the deadline. The first uses a model for which the provider reviews actions, so its user sees the same behavior as before. The second uses a model for which the provider returns no review. Before the deadline, the built-in check would have reviewed that session's actions, but now an action that needs review is held for approval or isn't carried out.